**Q: When reviewers flag the same mistake in dozens of translated files, you send agents to patch each file, don't you?**

No. In step 3 of Anthropic's code migration process for Claude Code (July 16, 2026), a mistake that a reviewer keeps catching across files isn't fixed per file. You add one sentence to the rulebook, the set of translation rules the agents follow, and regenerate the affected batch. The rulebook keeps growing through this step, and the code never gets hand-patched against it.

The findings come from two adversarial reviewers, which evaluate the implementers' work using separate contexts. When they disagree, the disagreement goes to a third agent.